**Why a Console API key session misses your Claude Code policy**

A CI job that runs Claude Code with the company's Claude Console API key won't pick up the policy set in claude.ai Admin Settings, and neither will a developer signed in under another organization. The Console organization that owns the key is distinct from the claude.ai Team or Enterprise organization. Accounts outside the managed organization fall beyond the reach of server-managed settings delivery.